**Structured Outputs in the Anthropic TypeScript SDK**

Structured outputs first reached the Anthropic TypeScript SDK as a beta, in version 0.69.0 on 2025-11-14. Version 0.72.0, released on 2026-01-29, added support for Structured Outputs in the Messages API. That same version changed where the message format is sent: the SDK migrated to sending it in `output_config` rather than in `output_format`.